**Attack surface analysis (Claude Security plugin)**

The attack surface analysis is a feature of Anthropic's Claude Security plugin for Claude Code. It follows the method described in Anthropic's research post "Using Claude to reduce the attack surface of code", and it applies that method by reading the code. The method's checks that build and run the code are left out. The analysis does not hunt for vulnerabilities, so it is no substitute for a Claude Security scan, which is the plugin's search for bugs across a codebase.